Standard data retention is what requests get when they come from one of your customers who isn't eligible for zero data retention (ZDR). Requests from eligible customers get ZDR. Since both kinds of customer can use the Claude models covered by your ZDR terms, their requests to those models go into different groups, for example a workspace for the eligible customers and another for the rest. This two-group separation of requests is how offering ZDR to end customers works.